# Annotated request: four mistakes in one raw HTTP call

A developer pasted this request while trying to reach Claude Models on Google Cloud (Anthropic managed), the Claude API that Anthropic runs and that you reach through a Google Cloud project:

```text
POST https://api.anthropic.com/v1/messages
x-api-key: <key>
anthropic-workspace-id: wrkspc_01AbCdEf23GhIj
Authorization: Bearer <token copied from a file last month>
```

**Line 1** points at the Claude API's own host. This offering answers at `claude.googleapis.com`, under a base URL that spells out the project, the location and the workspace. The familiar path, here `/v1/messages`, is added after `invoke`.

**Line 2** has to go. The credential is a Google access token in an `Authorization: Bearer` header, and `x-api-key` must not be sent.

**Line 3** also goes, because the workspace ID travels inside the URL.

**Line 4** is the right header with a bad habit behind it. Access tokens are short-lived, so produce one when the call needs it and don't keep it in a file. Where the gcloud CLI is installed, this command prints a token from Application Default Credentials, the mechanism that supplies Google credentials:

```bash
gcloud auth application-default print-access-token
```

The repaired lines read:

```text
POST https://claude.googleapis.com/v1/projects/my-project-id/locations/global/workspaces/wrkspc_01AbCdEf23GhIj/invoke/v1/messages
Authorization: Bearer <fresh token>
```

Those edits are the full set of three changes that any Claude API cURL sample needs: the base URL, the authentication header and the place where the workspace is named. If the corrected call comes back with a 404 `not_found_error`, look at the `model` field next, since that is the response when your Anthropic organization has no access to the model that the request names.